**Priority Tier capacity and overflow requests**

A Priority Tier commitment covers requests only up to the capacity the organization committed to. Anything past that point is served at the standard tier and priced at the standard tier. In Claude Platform's beta Usage and Cost Analytics API, this overflow therefore differs from covered traffic, which shows `service_tier: "priority"` and contributes zero token cost to the reported `amount` and `list_amount`.